**Q: I included a skill in my `REVIEW.md`. Does Code Review see its code samples exactly as I typed them?**

No. Code Review, the Claude Code service that reviews pull requests, changes some characters in the text of a `SKILL.md` that the root `REVIEW.md` includes. Backticks become ˋ, square brackets become parentheses, a pipe becomes ¦, and a space appears after the `<` in `List<String>` and after the `@` in `@alice`:

```text
In SKILL.md:       Use `items[0]`, never `List<String>`.
The review reads:  Use ˋitems(0)ˋ, never ˋList< String>ˋ.

In SKILL.md:       Run `ps | grep api` and ask @alice.
The review reads:  Run ˋps ¦ grep apiˋ and ask @ alice.
```

If a rule depends on those characters, state it in words too. Code Review includes a skill file only when it reads `REVIEW.md` from a protected branch.